**Finding what a Claude API cost row is attributed to**

Attribution for a row from the beta Get Cost By Dimension endpoint (`GET /v1/organizations/analytics/cost`) on the Claude API covers several areas in the example response:

- Identity: `actor`, `actor_type`, `api_key_id`, `user_profile_id`, `rbac_group_id`.
- Claude Managed Agents: `agent_id`, `deployment_id`, `environment_id`, `session_id`.
- Slack and Claude Tag (Claude in Slack): `claude_tag_category`, `claude_tag_user_id`, `slack_channel_id`.
- Location of the usage: `organization_id`, `workspace_id`, `claude_project_id`, `product`, `inference_geo`.
- Model and pricing: `model`, `context_window`, `cost_type`, `token_type`, `service_tier`, `speed`.
- Tag values: `tags`.

All of these keys live in the row's `group` object.